`TranscriptsRole` is the CloudFormation resource that creates the IAM role `anthropic-efs-${RoleDigest}-transcripts` for a customer-held Amazon S3 bucket in Enterprise Frontier Safeguards (EFS) on Claude Platform. Through it, Anthropic does three things under the `transcripts/` prefix: it writes transcripts, lists them and permanently deletes them. Reading a transcript is not among its abilities. The template says so in the role's description:

```yaml
RoleName:
  Fn::Sub: "anthropic-efs-${RoleDigest}-transcripts"
Description: Anthropic writes transcripts under transcripts/ through this role, and lists and permanently deletes them there; it cannot read one.
```